The host list `allowed_hosts` reaches beyond the sandbox in a Claude Managed Agents (beta) cloud environment with `limited` networking. It also governs `web_search` and `web_fetch`, even though those two tools execute on Anthropic's servers. Fetching a URL whose host is not matched by the list gives the agent an error result, and search results from unmatched hosts are left out. Keep in mind that any host added for the sake of these tools becomes reachable from the sandbox too.